To remove a memory from a memory store whatever its current content hash is, send `DELETE /v1/memory_stores/{memory_store_id}/memories/{memory_id}` to the Claude API with no hash condition attached. In practice that means omitting the optional query parameter `expected_content_sha256`, which otherwise ties the deletion to a match against the memory's `content_sha256`. This is how the beta Delete a Memory endpoint deletes unconditionally.